Code w/ Claude 2026 San Francisco was Anthropic's developer conference. It featured keynotes, demos and conversations with the teams behind Claude. Anthropic recorded this material at the event and describes it as "ready to replay." One of the recorded sessions is "What's new in Claude Code," given by Dickson Tsai of Anthropic on May 6, 2026, and its page on claude.com carries a "Watch recording" link.